**Q: The Video SDK secret has to go into my client app's config along with the key, right?**

No. In the Zoom plugin's Video SDK environment variable reference (the plugin is in Anthropic's knowledge-work-plugins repository), `ZOOM_VIDEO_SDK_SECRET` is listed as "Yes (server only)": it is required, but it belongs on the server and stays out of client configuration. Its job is Video SDK token/signature generation. Clients get what they need another way, by calling the URL in `VIDEO_SDK_TOKEN_ENDPOINT` to fetch a short-lived token. You find the secret in Zoom Marketplace, under your Video SDK app's App Credentials, the same place that holds `ZOOM_VIDEO_SDK_KEY`.